**Q: How many HTTP calls does the forecast tool in the C# MCP weather sample make?**

Two. The `GetForecast` tool in the C# Model Context Protocol (MCP) tutorial weather server starts by fetching `/points/{latitude},{longitude}` from the National Weather Service API and reading a forecast URL from `properties.forecast`. If no URL is provided, it throws an exception. Otherwise it fetches that URL and reads the forecast from `properties.periods`:

```csharp
using var jsonDocument = await client.ReadJsonDocumentAsync(pointUrl);
var forecastUrl = jsonDocument.RootElement.GetProperty("properties").GetProperty("forecast").GetString()
    ?? throw new Exception($"No forecast URL provided by {client.BaseAddress}points/{latitude},{longitude}");

using var forecastDocument = await client.ReadJsonDocumentAsync(forecastUrl);
var periods = forecastDocument.RootElement.GetProperty("properties").GetProperty("periods").EnumerateArray();
```

In this snippet `pointUrl` holds the `/points/...` path, and `ReadJsonDocumentAsync` is the sample's own `HttpClient` extension method, which performs a GET request and parses the JSON.